"What did the shampoo launch cost us in Claude?" asks the finance lead at a cosmetics brand. The work was spread over six claude.ai projects, and the developer has been adding up six figures by hand so that the launch budget can be billed.

Both halves of that request are reporting needs that project tags meet. Project tags are a beta feature for Claude Enterprise organizations, and each one is a label on a claude.ai project made of a tag key, such as `cost_code`, and a value, such as `CC-4410`. They let an organization charge Claude spend back to a cost center, a client-matter number or another code, and they give one total for a group of projects.

The developer sets the same `cost_code` value on all six projects through the Admin API. A report grouped by `cost_code` then shows a single total, counting usage from the time each tag was set.